Client construction is the point where a Claude Platform on AWS SDK client fails if the AWS region or the `workspace_id` is missing. The client throws there, and no request is sent to the server.

```python
from anthropic import AnthropicAWS

# Python: throws here if AWS_REGION or ANTHROPIC_AWS_WORKSPACE_ID is not available
client = AnthropicAWS()
```

The `ant` CLI behaves differently. It has no client to construct, a missing workspace ID doesn't throw, and `ant auth status` is the way to confirm the setup.